`Configs` on `BetaManagedAgentsAgentToolset20260401Params` lists per-tool settings for the agent toolset of Claude Managed Agents (beta) in C#. Two entries with `Enabled = false`, one for web fetch and one for web search, switch off both web tools. Enable either of them only for a job that needs the web.

```csharp
var toolset = new BetaManagedAgentsAgentToolset20260401Params
{
    DefaultConfig = new() { PermissionPolicy = new BetaManagedAgentsAutoPolicy() },
    Configs =
    [
        new BetaManagedAgentsWebFetchToolConfigParams { Enabled = false },
        new BetaManagedAgentsWebSearchToolConfigParams { Enabled = false },
    ],
};
```